An inventory lookup tool should not run on whatever input a stream delivered without a validation step first. In the Anthropic PHP SDK for the Claude API, tool input that was not valid JSON is empty in the accumulated message, and the tool would then have no item to look up. The parsing is done by `MessageAccumulator`, and the tools reach the request through the `tools: $tools` parameter of `createStream` (SDK v0.5.0 or later).

```php
$stream = $client->messages->createStream(
    model: 'claude-opus-5-6',
    maxTokens: 64000,
    tools: $tools,
    messages: [['role' => 'user', 'content' => 'Check the stock level of item A-100']],
);
```